**Cloud Storage setup steps: shared between platform and customer**

The Cloud Storage setup steps for Enterprise Frontier Safeguards (EFS) on Claude Platform are divided when the Google Cloud Storage bucket belongs to your customer. The customer performs the Google Cloud steps and nothing else, working with the Terraform file and commands that you hand over. Every remaining step falls to your organization. Tell the customer this when you send the steps, and tell them to bring any failure to you.